**Starting fresh on Claude Fable 5.1: add a Markdown limiter?**

*New project, no legacy prompts. A blog post says every Claude system prompt should include a long block against bullets, bold and headings. Should I add one for Claude Fable 5.1?*

Skip it for that model. Claude Fable 5.1 already formats sparingly, so a strict Markdown-minimizing prompt is a poor match. Depending on the model, a block that strict can suppress structure the content needs.

You have two sensible options on Claude Fable 5.1. Leave the block out entirely, or use a shorter formatting rule in its place if you still want some say over the layout. The same applies to anyone bringing an existing prompt to this model: remove the long block or replace it with something brief.